**What does a back-and-forth conversation look like in code with the Claude TypeScript SDK, and how should I type the history?**

Declare the history as `Anthropic.MessageParam[]`, the SDK's type for request messages, and pass the entire array to `client.messages.create`:

```typescript
import Anthropic from "@anthropic-ai/sdk";

const client = new Anthropic();

const messages: Anthropic.MessageParam[] = [
  { role: "user", content: "My name is Alice." },
  { role: "assistant", content: "Hello Alice! Nice to meet you." },
  { role: "user", content: "What's my name?" },
];

const response = await client.messages.create({
  model: "claude-opus-5-6",
  max_tokens: 16000,
  messages,
});
```

Each entry has a `role` and a `content`. The earlier exchange is included because the Claude Messages API is stateless, so unless you use a message thread, the name Alice reaches `claude-opus-5-6` only through this array. The first entry must have the role `user`.